Before launching a real-estate listing generator on Compute Engine, an engineer wants to see exactly what identity the machine presents to Anthropic, since so far she has only guessed.

With Workload Identity Federation (WIF), a Google-signed identity token is exchanged for a Claude API access token when its claims match a federation rule registered at Anthropic. Decoding the token from inside the workload shows those claims:

```bash
curl -sS -H "Metadata-Flavor: Google" \
  "http://metadata.google.internal/computeMetadata/v1/instance/service-accounts/default/identity?audience=https://api.anthropic.com&format=full" \
 | jq -rR 'split(".")[1] | gsub("-";"+") | gsub("_";"/") | @base64d | fromjson'
```

She checks three values in the output. The `iss` claim should be `https://accounts.google.com`, the `aud` claim should be `https://api.anthropic.com`, and `email` should equal the address in her federation rule. If all three agree, the next test is the exchange at `POST /v1/oauth/token`, which on success returns an `access_token` starting with `sk-ant-oat01-`.